**Q: My Auto mode test turn in Claude Desktop finished without any errors, and the log shows `requested`. Can I call our LLM gateway ready?**

Not yet. A passing test shows a `verdict` line, meaning the model provider's decision came back through the gateway. If `cli_api_auto_mode_server_check` has only a `requested` line and the turn finished, no action in that turn got a verdict.

Check the gateway's logs for errors on the requests that asked for the review. Handle a `500` or `502` like the `beta_rejected` reason: find out who refused. A refusing gateway must accept both `dangerous-tool-use` beta values and the `safeguards` field; if the provider refused, use a provider and model that run the review. With no errors, start a new session and ask for an action that Auto mode reviews, such as fetching a web page.